An infrastructure lead at a large agency, Farida, generates a list of 1,200 client repositories on GitHub and tries to give Claude read-only access to all of them at once. The request comes back with HTTP 400 and the code `repository_limit_exceeded`.

She has hit a limit of Update Bundle Repositories, the beta Claude Tag API endpoint that replaces the repositories a Bundle grants Claude access to (`POST /v1/organizations/claude_tag/bundles/{bundle_id}/repositories`). Both `repositories` (write access) and `read_only_repositories` (read-only access) may hold at most 1,000 distinct entries when the update adds an entry. The error is returned when the update adds an entry and the request or the Bundle would hold more than the limit.

Splitting the names over several calls to the same list does not help, because each call replaces the whole list. Farida trims it to 1,000 distinct entries or fewer.